An application already built around a Claude 4-series model may want to keep that model when creating an autonomous agent. The supported IDs from that series are:

- `claude-haiku-4-5-20251001`
- `claude-sonnet-4-6`
- `claude-opus-4-5-20251101`
- `claude-opus-4-6`
- `claude-opus-4-7`
- `claude-opus-4-8`

Any of these six can serve as the agent's model in Claude Managed Agents, which is in beta.